Where does the spreadsheet end up when an agent is told to build a financial model in Claude Managed Agents (beta)? For a session running an outcome, meaning a task that a grader checks against a rubric, the answer depends on the sandbox. Self-hosted sandboxes have no session outputs directory. In other sessions, the agent saves its deliverables, the spreadsheet included, under `/mnt/session/outputs/`.